**Q: What was Mintlify planning next after its first Claude deployments?**

At the time of Anthropic's case study, Mintlify, the developer documentation platform, had two efforts ahead at different stages. It was building multi-repository documentation orchestration, intended to maintain consistency across related codebases. It was also exploring proactive documentation intelligence, intended to identify documentation gaps before they became support issues. The case study described the first as under construction and the second as being explored. Both followed Mintlify's existing uses of Claude: an AI documentation assistant, an automated docs maintenance agent and Claude Code for internal engineering.